**Q: On-Call Kit: how long must an incident thread be silent before it counts as stale?**

Silence alone is never enough. In Anthropic's On-Call Kit, `stale` marks an open incident that looks abandoned, and the ONCALL.md policy template requires three conditions, which it calls legs:

1. The record or thread has been quiet for at least a team-set period. The template's placeholder is `{{24h}}`.
2. Nothing in the alert channels has named the incident in the last hour.
3. The incident's specific symptom is absent from current data.

The third leg has a condition of its own. It counts only if the relevant run or window actually completed, because "not failing yet" is not the same as "passing". A run still in progress cannot satisfy it.